Claude Tag identity tokens, the signed JWTs used in Federated agent access, cannot be revoked before they expire. No revocation list exists, and there is no introspection endpoint. Removing a gateway in the console makes Claude stop using that gateway at once, yet any token issued before the removal remains valid until its expiry, which arrives within 10 minutes.